**Why is there no Discussions tab on the MCP SDK repo I use? Does everything go to the main spec repo?**

It doesn't all go to one place. Each Model Context Protocol (MCP) SDK and project repository has its own issue tracker and its own Discord channel. Most of those repositories have GitHub Discussions turned off and use Issues instead, which explains the missing tab. The main exceptions are the modelcontextprotocol/modelcontextprotocol repository and the registry.

For your SDK, file a reproducible bug in that repository's issue tracker, and use its channel on the MCP Contributor Discord for development discussion. Vulnerabilities are different: those reports follow the MCP Security Policy and never go in a public channel.